Whether an application calls Claude through Google Cloud, AWS or Microsoft, it can show a summary of Claude's thinking ahead of the answer. Claude Models on Google Cloud (Anthropic managed), Claude Models on Google Cloud (Google managed), Claude Platform on AWS, Amazon Bedrock, Amazon Bedrock (bedrock-runtime) and Microsoft Foundry all join the Claude API in offering this at stable status. The feature they share is streaming thinking summaries, requested with `display` set to `"summarized"`.